Reconnecting self-hosted Claude Managed Agents servers after PgBouncer moves from transaction mode to session mode depends on how the pooler picks up the change. With a reload or a provider-managed PgBouncer, the servers themselves need an immediate restart. Docker Compose users run `docker compose restart cma-server` in the directory of the running stack, substituting `cma-onprem` on 0.15.0 or earlier. Kubernetes users run `kubectl -n cma-server rollout restart deployment -l anthropic.com/role=server`. Operators who run PgBouncer themselves can restart the pooler: start it again after stopping it with its `SHUTDOWN` command.